An engineer on a warehouse-robotics team has just edited `CLAUDE.md` and, before committing, wants to see whether the edit made the file heavier or lighter in Claude tokens than the last committed copy. Git's line counts do not answer that.

The Claude API's `count_tokens` endpoint can, with two calls. It is stateless, so the script fetches the committed text from git, reads the working copy from disk, counts each and subtracts. With the Anthropic Python SDK:

```python
from anthropic import Anthropic
import subprocess

client = Anthropic()
def count(text: str) -> int:
    return client.messages.count_tokens(
        model="claude-opus-5-6",
        messages=[{"role": "user", "content": text}],
    ).input_tokens

before = subprocess.check_output(["git", "show", "HEAD:CLAUDE.md"], text=True)
after = open("CLAUDE.md").read()
print(count(after) - count(before))
```

A positive number means the edit added tokens, and a negative one means it removed some. The result is specific to `claude-opus-5-6`, so the ID should match the model used for inference.